Subtitle editors use a review tool that discusses one film script with Claude over several messages. The developer wants each request compared with the one before it, but skipped the option on the opening message because nothing existed to compare.

Cache diagnostics on the Claude API expects the opt-in from the very first turn. The API stores a fingerprint only for requests that include the `diagnostics` object, so a skipped first turn typically leaves turn two with `previous_message_not_found`. The opening request should send `previous_message_id` as `null`, written `None` in Python. Its response carries `diagnostics: null`, since there is no earlier request. After that, every turn passes the `id` of the most recent response.

```python
r1 = client.beta.messages.create(
    model="claude-opus-5-6",
    max_tokens=1024,
    cache_control={"type": "ephemeral"},
    system=SYSTEM,
    messages=[{"role": "user", "content": "Review scene 1."}],
    diagnostics={"previous_message_id": None},
)
```

Turn two then sends `diagnostics={"previous_message_id": r1.id}`.